**Q: We want lasting ground rules for Claude Tag in our Slack channel. Should we just tell it and count on its memory?**

Put them in `Channel instructions` on the channel's Configure page instead. These are standing guidance that Claude Tag reads in every session in that channel, and they outrank channel memory. They cover tone, scope, what to route to a human, and what never to touch. A pilot channel's instructions might read:

```
Keep answers short and cite the dashboard you used. Only take on reporting questions for this team. Route anything about customer contracts to a human. Never touch production configs.
```

Channel members in your Claude organization can edit them unless `Channel member edits` is set to `Block`; an assigned channel manager still can.